At a payroll company, the security engineer reviews a supplier's controls while a lawyer reviews its contract. They keep finding out late that they flagged two halves of the same problem, and the ratings don't follow the company's own thresholds.

Two phrases in a Claude Cowork vendor review prompt fix this:

```
Score this vendor's SOC 2, security questionnaire, DPA, and MSA against our risk framework.
```

Naming the SOC 2, questionnaire, DPA and MSA together tells Claude to cross-read the security evidence and the contract terms. A control gap and a missing contract clause then show up as one finding instead of two reviews. The words "against our risk framework" point the scoring at the framework document in the working folder, so the vendor's tier and the go/no-go reflect the company's thresholds for data sensitivity and access.